**Q: Should our on-call calendar track TLS expiry for the Claude Enterprise MCP tunnel, or does the platform take care of that?**

It depends on who issued the server certificate. If your team issued it from your own certificate authority (CA), the expiry date is yours to track. No job renews a server certificate that you issued, and requests through the tunnel fail once it expires, so put the date on the calendar and renew before it arrives.

The other case is a tunnel whose server certificate is issued by the setup component. There, the manual tasks for your own certificates (adding a CA, checking a certificate, renewing it) aren't the ones to follow. Your job is to check that renewal runs.